**When a company doesn't report the metric you planned on**

Priya, a media-sector analyst, sketched a comparison of streaming companies and asked Claude to fill it in, only to find halfway through that one column couldn't be completed for several names. Different companies report different metrics, and some historical data may not be available through Claude's financial data integrations at all.

The remedy is to confirm availability before building anything. She can open the session with a question such as: "What operational metrics does Daloopa have for Spotify?" Daloopa is the integration that focuses on SEC filings and fundamentals. Once Claude answers, she can shape the comparison around what is actually accessible. That upfront check saves time and lets her adjust her analytical approach before any calculations depend on missing figures.